# What a Claude Enterprise member sign-out ends

Claude Enterprise organizations can sign a member out of Claude through the Admin API with `POST /v1/organizations/users/{user_id}/sign_out`. The endpoint is in beta, needs the header `anthropic-beta: admin-user-sign-out-2026-10-08`, and requires an Enterprise Admin API key with the `write:members` scope.

Three kinds of access end. First are sign-in sessions: every session on the person's account closes, on every browser and device. Second are trusted devices, meaning the browsers, computers, and phones that the person registered as trusted for sensitive actions. Each one has to be registered again. Third are the OAuth tokens issued for this organization, regardless of which app holds them. Claude Code or a third-party app must sign in again. Such a token almost always fails immediately, and an hour is the longest it can last.

Two cleanup steps accompany these. Claude forgets the browsers on which the person chose to skip two-step verification, so the second step returns at the next sign-in there. Claude also removes the push-notification registrations for the person's phones, desktop apps, and browsers, which stops notifications to them. That removal is asynchronous. It usually finishes within a minute and in rare cases takes longer. A 200 response confirms neither of these two steps.

The reach of the request differs by item. OAuth tokens are the only thing confined to the calling organization. Sessions, trusted devices, and push-notification registrations belong to the person's account, so someone who also belongs to other organizations, or who has an individual plan, is signed out there as well.